**Q: A plan isn't code, so you can't just run it. How did CodeRabbit start working out whether its AI-generated plans were any good?**

CodeRabbit had to build the means of doing so. The company already had a mature evaluation system for code review, but it had nothing for evaluating planning output, and creating that infrastructure became its own project. The work began with hand-tuned examples and manual inspection. The team then developed a library of LLM judges, language models that scored specific dimensions of plan quality. Anthropic described this effort in its May 27, 2026 article about the Claude-based planning system that CodeRabbit runs before code generation.